The Claude Tag Datadog connector is created with path prefixes, which determine the Datadog API routes that Claude can call through it. The prefixes cover read and query routes: metric, log, trace, and RUM queries, monitors, downtimes, dashboards, SLOs, notebooks, events, hosts, service definitions, and incident search. Datadog's key, user, integration, and log-configuration management routes are not covered, so Claude can't call those through the connector.